To let Claude drive a desktop app without writing the Messages API `tools` entry by hand, a developer using Anthropic's Python or TypeScript SDK can write just the actions: one method apiece, inside a subclass. The parent class generates the entry. That parent is the computer toolset, a beta class for computer use. Python projects must be on SDK version 1.12.0 or later to use it.